Satellite tiles make requests heavy, so a crop-monitoring agent on Claude Fable 5.1 swaps older field images for the text "[image omitted]" once a conversation holds more than ten. The Claude API's diagnosis comes back as `media_stripped`.

That pattern, with kind `blocks_removed` or `blocks_modified`, means images or documents in earlier turns were dropped, downsized or replaced by a placeholder, typically by a client media cap. Preserved thinking treats this as an edit, because a replayed `thinking` block verifies only against the conversation as it was sent.

Three measures help. The agent can downscale each tile at ingestion, before its first send. It can return tiles inside the `tool_result` of the tool that produced them, where server-side context editing is able to clear them later. A `file_id` is reserved for bytes that would otherwise drift between requests.